**Q: I upgraded my subscription on claude.ai ten minutes ago, but Claude Code still says Opus isn't available on my plan. Doesn't it pick up the change automatically?**

It doesn't. The login token Claude Code stores reflects the plan you had when you signed in, so an upgrade made on claude.ai has no effect in an existing session until you re-authenticate. Run these two commands in order:

```text
/logout
/login
```

You'll see slightly different instructions if the session is run by the Claude Desktop app. There, the `Claude Opus is not available with the Claude Pro plan` message tells you to `sign out and sign in again` and doesn't name the two commands.